Simon Data, a composable customer data platform (CDP) provider, used Claude to uncover previously hidden patterns and relationships in its data while maintaining strict governance standards, according to Anthropic's case study on Snowflake. Jason Davis, CEO and Co-Founder of Simon Data, said that access to Claude 3.5 models within Snowflake Cortex AI empowers the company "to more quickly unlock value for our shared clients in a way that is secure and governed."